**No purchase without an Approve click**

A single click on Approve in an e-mail is the condition for any purchase made through this Claude travel plugin: without it, no flight or hotel is booked. Once the traveller approves, a booking agent purchases the ticket or room under the traveller's own name and sends a confirmation. Both the e-mail and the agent belong to LetsFG, which sets out this rule in its Claude marketplace listing.